Cataloging sessions that a public library closed out on Friday are back after a restore from Thursday's backup. The systems librarian's cleanup script handles most of them, but one session rejects its delete and another rejects its archive. She considers interrupting them to force the matter.

After a self-hosted Claude Managed Agents restore, each session that ended after the backup must be archived, and each deleted one deleted again. A `running` session refuses both actions, and an `idle` session with a queued message can refuse the archive.

Interrupting carries a risk: the agent can answer a queued message again. She should pause the session's agent and retry when the agent is `paused`. If she read the list of paused agents before the restore and didn't note or archive that agent, she unpauses it after the last archive and delete.